An astronomy club's event planner uses the Claude API with web search for sky conditions and an MCP server for the club calendar. Its developer sends the function definitions only on the first request, and a later request fails with an error ending in ``but no `web_search` tool was provided``.

A server tool counts as still waiting to run when its `server_tool_use` or `mcp_tool_use` block has no result block. A follow-up that keeps it from running returns `was found without a corresponding ... block`. If that message ends with ``but no `<name>` tool was provided``, where `<name>` is the tool's name, or with `is not available after the last message`, the request has stopped defining the tool.

The planner should send the same `tools` array as before and, when the waiting call is the calendar's MCP tool, the same `mcp_servers`.